Context editing and server-side compaction are Claude API options for a conversation history that has to shrink. Context editing clears older content on the server, and compaction summarizes. Either one restarts the prompt cache only at the moment it clears or summarizes. Client-side trimming behaves differently: code that trims history on every turn restarts the cache on every turn.